A backend contractor wants proof that a new customer can connect a Zoom account and use the app end to end before it goes to reviewers. The Zoom plugin's Marketplace Publishing & ISV Guide tests the OAuth flow, the authorization handshake that gives the app its tokens, in five steps: generate the auth URL, complete OAuth manually in a browser, verify token storage, test API calls, and test webhook handling.

```javascript
async function testOAuthFlow() {
  // 1. Generate auth URL
  const authUrl = generateAuthUrl();
  console.log('Auth URL:', authUrl);

  // 2. Complete OAuth manually in browser
  // 3. Verify token storage

  // 4. Test API calls
  const client = new ZoomAPIClient(testAccountId);
  const users = await client.getUsers();
  console.log('Users:', users);

  // 5. Test webhook handling
  await simulateWebhook('meeting.started', testPayload);
}
```

`ZoomAPIClient` is the guide's per-account API client. The test is worth running because a broken OAuth flow is one of the guide's common rejection reasons.